**Q: Is it true that even Free plan users could build AI-powered artifacts in Claude? And what about company plans?**

Yes, Free was included. Anthropic's July 25, 2025 article "Build and share AI-powered apps with Claude" said the capability was available in beta to Free, Pro, Max, and Ultra plan users. Company plans came shortly after: an update dated July 31, 2025 made it available on Team and Enterprise plans. The capability in question is Claude-powered artifacts, which are apps built and shared in the Claude app that interact with Claude through an API.